A session that writes transcripts to a customer's Enterprise Frontier Safeguards (EFS) S3 bucket on Claude Platform cannot delete them, even though one IAM role handles both jobs. Writing under `transcripts/*` needs the job label `anthropic-efs-transcripts`. Listing and permanently deleting versions in that prefix needs `anthropic-efs-transcripts-removal`. The setup probe, confined to `transcripts/test-setup/*`, is written, listed and removed under `anthropic-efs-transcripts-check`. These labels are source identities, tested through `aws:SourceIdentity` in each S3 statement of the role `anthropic-efs-${RoleDigest}-transcripts`, whose `${RoleDigest}` part is substituted by the CloudFormation template.